**When a new model launches, I look at the published scores and switch if they're higher. Isn't that enough?**

The Claude Academy course AI Fluency for Scientists (beta) argues that it isn't. New models come out often, and their public scores say little about your own work. The course has you build your own benchmark of five tasks, a repeatable way to measure whether AI is improving at the tasks you care about. With it, you can tell in minutes whether a new model is better at your work. You also decide in advance what you will do when a model does improve.